**Train and test: roles in each round**

Train and test are the two slices of the default data split for hill-climbing a Claude app, meaning repeatedly changing it and re-running a fixed eval. Train supplies the transcripts read each round by the analyzer, which studies them to propose changes. Test consists of all remaining cases, and the analyzer never opens it. Both slices are scored every round. The test score has two jobs: it selects the winning round, and it is the headline number that gets reported.